An escape-room company generates hint sheets with an agent, and the designer who requests them wants a clickable way to look into each run. The developer had started sketching a viewer page of his own.

Claude Managed Agents already offers a trace for each session at a predictable address. Once `client.beta.sessions.create` returns in the TypeScript SDK, the result exposes `session.id` and `session.status`, and the ID completes the URL:

```typescript
console.log(session.id, session.status);
console.log(`Trace: https://platform.claude.com/workspaces/default/agents/sessions/${session.id}`);
```

He can post that link beside each hint-sheet request. One segment depends on the account setup: `default` is correct when the API key is in the Default workspace. If the company's key belongs to another workspace, that workspace's ID replaces `default` in the path, and the rest of the address stays the same.